**Two TypeScript pitfalls for Claude Code Action contributors**

An unused variable is enough to fail `bun run typecheck` in the anthropics/claude-code-action repository, because its strict TypeScript setup turns on `noUnusedLocals` and `noUnusedParameters`. A second pitfall concerns fields that belong to a specific entity, for example `context.issue` and `context.pullRequest`. Before reading them, a contributor calls `isEntityContext(context)`. The call is needed because the context's type is a discriminated union, named `GitHubContext`.